**Exit of `while response.stop_reason == "tool_use":` and the two lines after it**

`while response.stop_reason == "tool_use":` ends as soon as a Claude Messages API response no longer asks for tools. This statement is the agentic loop, which runs requested tools and returns their results. Control then passes to code that scans the last response for a block of type `"text"` and prints it, as in this Python for the Anthropic SDK:

```python
final_text = next(block for block in response.content if block.type == "text")
print(final_text.text)
```